A bicycle retailer's shopping agent built up years of notes about road bikes. The company is now adding camping gear, and piling tent notes into the same collection makes it ever more sprawling. The bike knowledge is still needed.

In Claude Managed Agents, the approach is to attach two memory stores (beta) to the session. When a store has outgrown its useful scope, a fresh store takes the new content and the original is attached with `read_only` access. The agent reads from both and writes only to the new one, so the bike notes stop growing in these sessions. The fresh store also gets its own 10,000-memory limit.

Attaching a store is a session operation and uses the `managed-agents-2026-04-01` beta header. On Claude Platform on AWS and Claude Models on Google Cloud (Anthropic managed), sessions on self-hosted environments can't use memory stores.